A wedding-planning app brings in a contractor to tune prompts, and the founder looks for a way to let him into the Claude Console of the company's Claude Platform on AWS organization.

Entry runs through AWS IAM, because Claude Console access on this platform is federated. The contractor needs an IAM role that holds this permission:

```
aws-external-anthropic:AssumeConsole
```

He assumes that role, opens the **Claude Platform on AWS** service page in the AWS Console, selects **Admin** or **Developer**, and clicks **Sign in**. The AWS Console issues a JWT (a signed token) and redirects him to `platform.claude.com`.

The founder doesn't have to create a Claude Console user in advance. On the contractor's first sign-in, the platform provisions his user just-in-time.